The `CLAUDE.md` guide in the anthropic-sdk-typescript repository tells contributors to match the other SDKs on behavior. It lists what that covers: helper and option names, defaults, wire values, retry rules, credential precedence, and environment variables. Structure, naming style, and API shape are taken from the language at hand instead. Where a change diverges from the other SDKs, the divergence goes in the pull request description, not in a code comment.